Drafting a sales FAQ for an inventory-reporting dashboard, an engineer writes: "Because the usage is charged to your Claude organization, your organization's data settings cover it." The sentence sounds logical and is wrong.

Under Linked billing, the beta Claude Platform OAuth feature that charges Claude API requests to a customer's organization, only the payer changes. The requests still run in the organization of the company operating the app, under that company's data retention and encryption keys. The customer's zero data retention (ZDR), business associate agreement (BAA), customer-managed encryption keys (CMEK), and IP allowlist don't apply to them.

The FAQ should say that the dashboard company's retention and keys govern this usage. It also needs a firm exclusion: Linked billing must not be offered to a customer that needs HIPAA, FERPA, or customer-managed encryption key coverage for this usage.